Once a project's build plan is written, the remaining step is to tell the agent which project to run. The Long-Horizon Coding Agent Demo, Anthropic's no-longer-maintained AWS re:Invent 2025 demo, handles this by having you pass the project name to make on the command line as `PROJECT_NAME`. Substitute your project's name for the stand-in `myapp` and use either the `launch` or the `launch-local` target:

```bash
make launch PROJECT_NAME=myapp
make launch-local PROJECT_NAME=myapp
```